Someone who wants Claude to write, edit, review or customize a tinydot site can work in either of two ways. On a Mac, the work can go through the tinydot folder; anywhere, it can go through the tinydot connector. The Claude marketplace plugin that offers both routes is named Tinydot.